A smart-home troubleshooting app knows the thermostat's latest reading before a conversation starts. Its developer tries to save a round trip by including that reading at session creation, dressed up as the answer to a tool call, and the request is refused.

In Claude Managed Agents, the `initial_events` list on session creation accepts only `user.message` and `user.define_outcome`, with at most 50 events. The tool-result kinds, `user.tool_confirmation`, `user.tool_result` and `user.custom_tool_result`, are rejected because no agent turn exists yet. `user.interrupt` is rejected because there is no turn to stop. One refused event means that no session is created.

The reading can travel as ordinary message text, as in this Python example:

```python
session = client.beta.sessions.create(
    agent=AGENT_ID,
    environment_id=ENVIRONMENT_ID,
    initial_events=[
        {"type": "user.message", "content": [{"type": "text", "text": "Thermostat reads 14 C. Why is the heating off?"}]},
    ],
)
```